If a skill or command disappears after an update to Claude Code 2.1.299, one cause to check is its name on disk. Renaming the file or folder brings it back when the old name held `<`, `>`, or any character that is hidden, changes text direction or looks like a blank. Claude Code withholds such skills and commands under the loading rules introduced in that release, and it disregards a `name:` field written with the same kinds of characters.